The balance between latency and quality was "the perfect sweet spot for us," and the reasoning capabilities were "great," in the view of a Shopify executive describing Claude on Google Cloud as used in Sidekick, Shopify's merchant assistant. Sidekick was running Claude Sonnet 4.5 when Anthropic's case study on Shopify appeared. The executive quoted was Shopify's Vice-President & Head of Machine Learning, Andrew McNamara.